Mariana, an engineering manager, was planning her day at a developer conference and had only a short gap between two meetings. She did not want slides about what might be possible. She wanted to watch someone start with nothing and end with software running online, and she needed to know whether that would fit into her gap.

One session at Code w/ Claude 2026 matched what she was after: "Building with Claude on Google Cloud." Its listing describes it as "A live build from zero to deployed in thirty minutes." The format is a live build, so the work happens during the session itself. The starting point is zero, the end point is a deployed app, and the stated length of the build is thirty minutes. Mariana checked that figure against her calendar and marked the session.